**Status says `running`, but as far as I can tell the agent is just sitting there waiting on an async tool. Safe to interrupt so I can swap MCP servers?**

Interrupting has a cost in that situation. A Claude Managed Agents session must be `idle` before `sessions.update()` changes its agent configuration (`tools` or `mcp_servers`), so a `running` session has to be interrupted first.

With async tools, `running` can mean exactly what you describe: the agent is only waiting for a call. An interrupt ends that work. If you need the outcome of the pending call, let the session reach `idle` and update it then. If the work is expendable, interrupt, confirm that the status is `idle`, and send the update.